Check the suffix before deleting a database from a Docker Compose deployment of self-hosted Claude Managed Agents, because two cleanup commands differ only there. Client writes from between a backup and its restore live in `_upgraded` and can't be recovered once it's dropped. When you're certain that they can go, run this in the old Compose directory:

```bash
docker compose exec -T postgres sh -c 'psql -U "$POSTGRES_USER" -d postgres -c "DROP DATABASE ${POSTGRES_DB}_upgraded"'
```

The copy left by a finished backup test is `_restored`:

```bash
docker compose exec -T postgres sh -c 'psql -U "$POSTGRES_USER" -d postgres -c "DROP DATABASE ${POSTGRES_DB}_restored"'
```